Between 20 and 50 dollars a month is what Djay Lee said he once spent on web novels and webtoons. He told Anthropic, for its customer case study, that he moved to a product that writes endless stories made just for the user. That product is the character chat on WRTN, the Claude-powered platform Lee co-founded, where people participate in stories as they unfold rather than only reading finished novels or comics.